# How to build a prefilled Claude Code session link for iOS and Android

These steps produce a `claude://` link that opens the new-session composer in the Code tab of the Claude mobile app with a task, a GitHub repository, and a branch already in place. The person tapping it needs Claude Code access on their account, or the link won't work.

1. **Start with the route.** `claude://code/new` opens the composer by itself. Its parameters, `q`, `mode`, `repo`, and `branch`, are all optional, so add only those you want.

2. **Add the text with `q`.** The value of `q` is placed in the composer as prefilled text. The app also accepts `prompt` as another name for the same parameter.

3. **Encode every value.** All parameter values must be URL-encoded. A space becomes `%20`, so "Fix the failing test" is written `Fix%20the%20failing%20test`.

4. **Pick a repository with `repo`.** Use `owner/name` format, with the slash encoded as `%2F`: `repo=anthropics%2Fclaude-code`. Letter case doesn't matter. The app ignores the value if the repository isn't in the GitHub account connected by the person who opens the link.

5. **Pick a branch with `branch`.** This parameter requires `repo`, so include it only alongside a repository.

The finished link joins the pieces with `?` and `&`:

```
claude://code/new?q=Fix%20the%20failing%20test&repo=anthropics%2Fclaude-code&branch=main
```

Opened on an iPhone or an Android phone with the Claude app, it shows the composer containing "Fix the failing test", with `anthropics/claude-code` and its `main` branch pre-selected, provided that repository is in the connected GitHub account.